**Getting direct-path grants from the cma-dispatcher chart**

Upstream installs of Anthropic's `cma-dispatcher` hold no verbs beyond those they use, because the chart's Role contains the claim path's grants, for the mode where the dispatcher creates a SandboxClaim per CMA session. A cluster on the GKE add-on needs the direct path instead, where the dispatcher creates Sandboxes and nonce Secrets itself and so needs other permissions. One setting alone makes the chart add them to the Role: `platform: gke`.